**`ecdsa_p256_sha256`: signature encoding? Key format? Existing libraries?**

For a key with that `algorithm` in the Access Transparency transparency log (beta), the checkpoint signature is ECDSA on curve P-256, encoded as ASN.1 DER and computed over the SHA-256 of the note body. The note body means every byte before the checkpoint's blank line, trailing newline included.

The key's `verifier_key` string has the form `<origin>+<key_hash>+<base64 key>`. Decoding the base64 portion gives a one-byte type identifier, `0x02`, and then the DER-encoded public key.

As for libraries, any C2SP tlog-tiles tooling with support for ECDSA note keys accepts the `verifier_key` string as it is. The Go module `github.com/transparency-dev/formats` is one example.